**Q: I've written plenty of API wrappers. I expect that even with Zoom Rivet I'll be hand-rolling token handling, paging and retries, right?**

Not according to the OpenAPI reference in the partner-built Zoom plugin, in the anthropics/knowledge-work-plugins repository. It says that Zoom Rivet, Zoom's official API client library, handles those three concerns: auth through automatic token management, pagination through built-in helpers, and rate limiting through built-in retry logic. The hand-rolled work you describe applies to the other route. When you build on Zoom's OpenAPI specs, the reference lists auth handling, pagination and rate limiting as all manual, so a generated client leaves each of them for you to write.